**One company account behind every kennel's questions**

A dog boarding chain runs a booking agent on a self-hosted Claude Managed Agents server. Under the `oauth_exchange` supplier, the chain's HTTP callback signs an assertion that the server trades for a short-lived gateway token. That token names only the company, yet each session gets its own, because the callback leaves `reuse` out.

The callback's reply has status `200` and two fields, `assertion` and `reuse`. The second says which sessions can use the token. Its default, `session`, limits the token to the session in the request. With `deployment`, sessions share the token:

```json
{ "assertion": "<signed JWT>", "reuse": "deployment" }
```

This value is right here only because the token names the organization and no person. If the chain later signs assertions for individual managers, so that a token names one user, the callback must go back to `"reuse": "session"`.